**Decision guide: which Claude deployment resembles your problem?**

The companies profiled in Anthropic's guide "Building effective AI agents" apply Claude to distinct problems. Matching your situation to one of them points to the most relevant example.

**Developers struggle to understand a very large codebase.** Look at Augment Code, which uses Claude on Google Cloud's Vertex AI to help developers navigate millions of interdependent lines of code and to write, document and maintain code more efficiently.

**People at different skill levels need observability data.** Grafana's Claude-powered assistant takes natural-language questions from anyone from junior engineers to CTOs. Asked "What's the request latency for my checkout service?", Claude finds the relevant metrics and builds appropriate queries in PromQL and LogQL.

**Hard support cases matter more than simple ones.** Assembled's Assist platform targets complex Tier 2+ issues rather than only deflecting easy queries. The guide reports customer satisfaction up 20% with lower support spend, escalations down by over 50%, and cases solved per hour up by more than 30%.

**Work involves long documents and detailed instructions.** Legora runs its whole legal platform on Claude and scored 18% higher on its proprietary large legal evaluation set. The guide credits Claude Sonnet's consistency over large tasks and documents and its accurate following of complex instructions, which let Legora build agentic workflows that adapt to practice areas and client requirements.

**A process spans many platforms at high volume.** Advolve uses Claude to orchestrate all of its digital customer acquisition, handling millions of ads simultaneously across platforms with real-time data validation and dynamic budget allocation.